**Q: Reviewing a report from the claude-api skill's `latency-optimize` workflow, and every single table has a dollar column next to the timings. Isn't cost off topic for a speed project?**

It belongs there whenever time and money both matter to you. In that case the workflow puts a latency column and a cost column in every table, so each candidate change shows its wait and its price on the same row. That includes intermediate tables as well as the final summary.

One of the workflow's fixed ground rules points the same way: seconds, quality and cost are reported together. Where a result depends on paying more, the report also shows what the changes that add no cost achieve alone. Work aimed mainly at spend belongs to the sibling workflow, `cost-optimize`.